**When a group's shared budget starts counting in Claude Enterprise**

Suppose an admin on a Claude Enterprise plan gives a group a single shared monthly budget partway through a month. What the members spent earlier that month doesn't count against it, because counting begins only once the budget exists. With each new month, it resets. This optional shared amount for a group is called a pooled budget.